**Whose login should the team's Slack assistant use?**

Priya manages operations at a logistics firm. Her team wants to tag Claude in Slack for help with the issue tracker and a GitHub repository, and she assumes someone has to lend it a personal login.

Claude Tag doesn't work that way. In Slack channels, and in group DMs that include Claude, Claude acts with its own service accounts rather than as a specific user. An organization Owner provisions this identity, so Claude has its own account in each system it works in:

- **Slack:** the Claude app
- **GitHub:** the Claude GitHub App
- **Every other connected tool:** a service account

Priya's step is to ask an organization Owner to provision the identity. One-to-one DMs differ: when the user has connected a Claude account, the session runs on that person's own claude.ai account.